**Which query parameters should my redirect handler read when Claude authorization fails, and is every failure sent there?**

Claude Platform OAuth (beta) puts `error`, `error_description`, `state`, and `iss` on your redirect URI. Two standard RFC 6749 values to handle are `access_denied`, where the person declined or can't approve the request, and `server_error`, where `auth.claude.com` failed to process it and you ask the person to try again.

Some failures never reach your handler. The `request_uri` from the pushed authorization request (PAR) endpoint lasts 10 minutes and works once. If it has expired or was already used, `auth.claude.com` displays an error page and doesn't redirect the browser. Your app then starts over with a new pushed authorization request.